**Q: I heard that every new credential feature in Claude Duet gets red-teamed before release. Is that accurate, and what else did the red teams look at?**

That's accurate. Anthropic says each new Claude Duet credential feature is red-teamed on an isolated rig before it ships to anyone. More broadly, red teams tested whether Claude Duet would leak information, act without approval, or follow malicious prompts. Anthropic also built a threat model of the whole system, covering the repositories and trust boundaries that Claude Duet touches.